**Questions advisors ask about `/prospect-intake`**

These answers describe the prospect-intake skill in Claude for Financial Advisors, Anthropic's plugin of advisor workflows for Claude Cowork.

*What do I get back?*
The skill cleans up the prospect's statements, exports and screenshots and normalizes them into a single consolidated view. It then returns a prospect summary in plain English, a detailed analyst handoff and a friendly "what to expect" memo. The memo is offered as an email draft on approval.

*Will it draft my proposal or suggest an allocation?*
No. Producing the proposal, recommending an allocation and quoting fees all fall outside the skill. Your firm's analysts use the handoff to build the full investment proposal, which covers the proposed allocation, expected outcomes, fees and transition plan.

*Which formats can I upload?*
PDFs, CSV files and screenshots are accepted, and so is pasted text.

*The prospect promised to send statements. Can the work start on that basis?*
On the upload path, the skill instructs Claude to hold until the files have actually arrived. A promise of files is not grounds to proceed, and Claude is told never to make up holdings in the meantime.

*I already talked through goals with this person. Do I have to repeat them?*
You may not need to. If a meeting-intelligence tool is connected, Zocks for example, the skill directs Claude to look there for an earlier conversation with the prospect. Goals, life details and account mentions it already captured are reused and attributed to that conversation, and they are not treated as missing information when the files are cleaned.